**Summarizing context management after a beta Claude call in C#**

Writing a status line about what happened to the context during a turn means reading two separate parts of the `BetaMessage` that the Anthropic C# SDK returns. Whether compaction took place is learned from the content blocks, where it shows up as a `BetaCompactionBlock`; its text stays out of the status line because it can hold secrets. Token counts for context edits come from a different field that may be null, `ContextManagement`, through `AppliedEdits` and `ClearedInputTokens`.

```csharp
if (resp.ContextManagement is { } ctx)
{
    foreach (var edit in ctx.AppliedEdits)
        Console.WriteLine($"cleared {edit.ClearedInputTokens} tokens");
}
```